The plugin-structure skill in the plugin-dev toolkit has a defined set of triggers. Its README says Claude Code activates the skill when users ask to "create a plugin" or "scaffold a plugin", need to "understand plugin structure", want to "organize plugin components", need to "set up plugin.json", want to "add commands/agents/skills/hooks" or need "configure auto-discovery" help. Questions about `${CLAUDE_PLUGIN_ROOT}` usage, plugin architecture or best practices trigger it as well.